Claude Fable 5.2's `thinking` blocks were replayed to five other models on the Claude API on 2026-11-25: Claude Fable 5.1, Claude Opus 5.5, Claude Sonnet 5.5, Claude Haiku 5.5 and Claude Opus 5. All five dropped the blocks with the reason `model_binding_mismatch`, meaning the reading model could not use them, and the requests returned HTTP 200. In the opposite direction, Claude Fable 5.2 read blocks from each of the five, and `input_transformations`, the list that reports dropped blocks, was `[]`.